# Two Kinds of Prompt Edits When Moving to Current Claude Models

Migrating a prompt from an earlier Claude generation to a current model usually involves adding some text and removing other text. The two edits address different problems, so it helps to treat them separately.

**What to add.** A migrated prompt should state precisely what you expect to see in the response. Spell out the behavior instead of hoping the model infers it. One practical technique is the modifier: a word or sentence that asks for higher quality or greater detail, which can improve the result. Compare a bare request:

```text
Create an analytics dashboard
```

with the same request framed by modifiers:

```text
Create an analytics dashboard. Include as many relevant features and interactions as possible. Go beyond the basics to create a fully-featured implementation.
```

Particular features deserve their own mention. If the dashboard should have animations or interactive elements, name them in the prompt.

**What to remove.** Many older prompts carry "anti-laziness" instructions, meaning text that urged the model to be more thorough or to reach for tools more aggressively. Previous models needed that encouragement. Claude 4.6 models are more proactive, and they might overtrigger on the same wording, reacting to it more strongly than intended. During migration, scale that guidance back.

These edits are compatible once you look at what each one targets. A description of the deliverable tells Claude what the finished work should contain, such as a fully featured dashboard with interactive controls. A standing push toward thoroughness or heavy tool use compensates for tendencies of earlier models, and that is the part to reduce when the target is a Claude 4.6 model.